A passing signature check doesn't prove that a Claude Enterprise MCP tunnel release is the intended one, since an older release that Anthropic signed verifies too. Values read from the registry therefore shouldn't be used for verification. The chart version and the `sha256:` digests for the chart, gateway and client need to come from the MCP tunnel releases page, which also lists the replacement `--certificate-identity-regexp` value for cosign when the signing identity is changed.